A batch prediction job in Google Cloud can't serve as the place to finish a paused turn on Claude Models on Google Cloud (Google managed). Under Resumable Messages (beta), the resuming request carries the resumption token that the earlier response returned. Requests inside a batch prediction job aren't able to send a token, so they have no way to pick the turn up. The restriction also runs the other way, because a request in one of these jobs doesn't get a token in the first place.